**A skill update went through with no confirmation**

Kwame, an operations manager, refines a weekly-report skill in Cowork in Claude Desktop. He clicked to update it from a file card, expected a dialog asking whether he was sure, and saw the change apply at once. It was the wrong draft.

The way back is the Undo toast, a brief on-screen notice with an Undo action. Claude Desktop v1.44121.1 (2026-09-02) changed updating a skill from a file card or a skill proposal so that it applies in one step and shows that toast instead of a confirmation dialog. Kwame chooses Undo on the toast to reverse the update.

A confirmation can still appear in some places. Where it does, its Update button is the pre-selected action, so Kwame should check the skill before accepting it.